**MCP server scope in multiagent Managed Agents sessions**

MCP servers are agent-scoped in Claude Managed Agents multiagent orchestration (beta). Each agent definition declares its own servers and tools. If only a subagent declares a server, the agent that the session runs has no access to it. Inline agents, which are unsaved agents defined when work is handed out, have no definition of their own. They use the MCP servers and tools of the agent that the session runs.